**Q: Do I have to list every Claude Tag agent in my Google Cloud workload identity provider's attribute condition? We have lots of channels.**

No. For Claude Tag's federated agent access, a condition on your **Subject prefix** accepts every agent in your organization:

```
assertion.sub.startsWith("wimse://identity.anthropic.com/org/<your organization ID>/agent/")
```

If you mapped `attribute.org` from `assertion.tenant`, this condition does the same:

```
attribute.org == "<your organization ID>"
```

You can list full subjects instead, but the list must include the subject of each agent that needs access, or Google refuses that agent's token exchange. Before you add any full subject, check that it starts with your Subject prefix, the `wimse://` string in the first condition.